**Automating legacy software that only has a screen**

*Our ops team spends hours clicking through a vendor portal and an old desktop program. Neither one has endpoints we can call. Is an agent even possible here, or do I need the vendors to build integrations first?*

You don't need the vendors to build anything. Anthropic's Python and TypeScript SDKs include a browser toolset and a computer toolset, both in beta, for building an agent that works inside a web browser or on a desktop. Such an agent can use applications that have no programmatic interface. The browser toolset suits the vendor portal, and the computer toolset suits the desktop program. In both cases you supply a driver, the component that actually operates the browser or desktop.